A single leftover setting can make the `ant` CLI pass over its active profile and authenticate with Google Application Default Credentials. That happens when a project, a workspace ID or a location for Claude Models on Google Cloud (Anthropic managed) is set, since any one suffices and these settings outrank the active profile. The Workload Identity Federation environment variables still rank above them. To find the setting, check the `ANTHROPIC_GOOGLE_CLOUD_*` variables and the `--google-cloud-*` flags.